Digging through a parts drawer, Hana finds a generic ESP32 board with a display she wired up herself last year. She asks whether Anthropic's example desk pet for Claude will run on it or whether she has to order different hardware.

As written, the firmware needs a specific board. The claude-desktop-buddy firmware targets ESP32 with the Arduino framework, and it depends on the M5StickCPlus library for its display, IMU (motion sensor) and button drivers. Having an ESP32 chip is therefore only part of the requirement.

Hana has two routes. She can get an M5StickC Plus, the board the firmware runs on as published in the anthropics/claude-desktop-buddy repository. Or she can use a fork of the firmware that swaps the display, IMU and button drivers for ones matching her own pin layout.